Before signing off a specification, a product owner wants a list of the margin notes on the Confluence page that nobody has closed yet, without scrolling through the whole document.

Confluence calls these inline comments: comments anchored to highlighted text. The endpoint reference in the confluence-api skill of Anthropic's claude-tag-plugins repository gives a per-page listing with a `resolution-status` param that accepts `open`, `resolved` or `dangling`. For the unfinished notes she asks for `open`:

```
GET /api/v2/pages/{id}/inline-comments?resolution-status=open
```

Inline comments in general live at `GET/POST /api/v2/inline-comments`. A POST body there includes these properties:

```
inlineCommentProperties: {"textSelection","textSelectionMatchCount","textSelectionMatchIndex"}
```

The same reference cautions that inline comments are created from the editor, and that the API can read and reply to them but can't anchor a new selection.